Judging whether a fix for lost reasoning worked requires a starting figure to compare against. For applications on Claude API models with preserved thinking, such as Claude Fable 5.1, take the replayed test conversations and ask of each whether it ever broke, meaning a thinking block failed the check after an earlier turn was edited. Divide the number with a first break by the total. That share is the migration's baseline.